**`plugin_limit_exceeded` and the 200-ID maximum**

`plugin_limit_exceeded` comes back with status `400` from the Claude Tag API (beta, available to Claude Enterprise organizations only) when two things are true together: the request adds a plugin to a Bundle, and its `plugin_ids` contains more than 200 distinct IDs. Trim the list to 200 or fewer and send it again.

```text
plugin_ids: must hold at most 200 distinct entries when it adds one
```